During a cloud cleanup, a developer at a bike-rental service considers deleting the permissions that let Anthropic reach the company's bucket. The service's support bot still sends live requests through the workspace tied to that bucket.

Removing access is allowed, but it has a consequence and a procedure. With customer-owned storage in the Enterprise Frontier Safeguards (EFS) beta, a customer can remove Anthropic's access to a bucket on either Amazon S3 or Google Cloud Storage. The way to do it is to follow the "Stop using your bucket" steps for that bucket type, in order.

The consequence concerns Sealed Safety Data, meaning prompts, responses, and model reasoning encrypted in Anthropic's format. For that category, requests in the affected workspace may be refused until access is restored, so the support bot's calls could be turned away.